**We're on Microsoft Foundry and Amazon Bedrock. Is the hour-long Claude cache off limits?**

*A teammate insists the longer prompt cache only exists on Anthropic's own API.*

Your teammate is mistaken. The 1-hour duration is available on every platform that supports Claude prompt caching, and both Microsoft Foundry and Amazon Bedrock support it. You ask for it by adding a `ttl` (time to live) field to the `cache_control` definition, leaving `type` as `"ephemeral"`:

```json
"cache_control": {
  "type": "ephemeral",
  "ttl": "1h"
}
```

Without `ttl`, an entry gets the default 5-minute lifetime. Budget for the change before rolling it out, because the 1-hour cache costs extra. Prompts that you send more often than every 5 minutes can stay on the 5-minute cache, which keeps refreshing at no additional charge.